`marketing-claims-review` is a skill in the product-legal plugin (also called the Product Counsel plugin) in Anthropic's claude-for-legal GitHub repository. It reviews marketing copy, such as landing pages, emails, ads and taglines, for claims that need substantiation, reframing or cutting. According to its description, it should be used when someone says "review this marketing copy", "check these claims", "can we say this" or "is this puffery or a problem", and also when marketing content is pasted into the conversation.